While reviewing a list of her company's credentials for Claude, an administrator is alarmed by three things: a key she turned off last month still appears, one key has no expiry date, and another has no creator.

All three have defined meanings in the `api_keys` array returned by the Compliance API endpoint `GET /v1/compliance/organizations/{organization_id}/settings`, which lists the Compliance API keys of the organization hierarchy.

A deactivated key has `is_active` set to false. It stays listed for audit visibility but cannot authenticate requests. `expires_at` gives the time when a key will stop authenticating, and null means the key does not expire. `created_by_id` identifies the user who created the key, and it is null when automation created the key or when the creator's account no longer exists. To count active keys, she filters on `is_active` and checks `expires_at`.